The `type` inside `evaluation`, an object on Claude Managed Agents (beta) tool use events, identifies the resolved permission policy that produced the call's outcome. `{"type": "always_allow"}` accompanies a top-level `evaluated_permission` of `"allow"`. `{"type": "always_ask"}` accompanies `"ask"`, which means the call paused for your approval. When `type` is `"auto"`, the object also holds the server's determination in a nested `evaluated_permission`, and that nested object's `type` matches the top-level outcome:

```json
{"type": "auto", "evaluated_permission": {"type": "allow"}}
```